**`manifest_version`: one prefix removed, four routes to `null`**

`manifest_version` in the Claude Enterprise Plugins API is a plugin's declared `version` minus one leading `v` or `V`, which turns `"v1.4.0"` into `"1.4.0"`. A declared version still reads `null` if the remainder does not start with a digit (`"latest"`), if it has more than 64 characters, or if it uses characters other than ASCII letters, digits, `.`, `+`, and `-`. A plugin version whose `version` was not recorded can read `null` as well. The field is not unique, and `version` never causes an upload to be refused.